Thinking blocks hold a model's reasoning, and on Claude Fable 5.2 and Claude Mythos 5.2 they can be dropped with no error in two cases. The first is a change of model: some switches, such as returning to Claude Fable 5.1, discard the conversation's reasoning. The second is a change of account: a block sent by an account that didn't produce it and isn't linked to the producer is removed before the model receives it, and the request succeeds. Check which switches keep the reasoning before moving a conversation to or from either model.